**`/healthz` and the Activity tab for queued sessions**

The `/healthz` body of the Claude Code self-hosted runner orchestrator, the process that starts on-demand runners, reports queue counts, and it is the first check when sessions stay queued. Next, open your environment's **Activity** tab on the **Cloud environments** admin page at https://claude.ai/admin-settings/cloud-environments. Expanding a failed session there shows its spawn error, and selecting **Retry** re-requests it. Self-hosted environments are in public beta for Team and Enterprise plans.